**Timeline: Skyline from 2008 to the work recovered with Claude Code**

This sequence comes from Anthropic's article "Onboarding Claude Code like a new developer: Lessons from 17 years of development." Undated steps are placed relative to that article.

**2008.** Active development begins on Skyline, open source software that helps researchers detect and quantify proteins in things like blood plasma and tissue. Brendan MacLean maintains it as principal developer at the University of Washington's MacCoss Lab.

**Three years before the article.** MacLean lost the developer who maintained Skyline's nightly test management module and stopped adding features to it. The module was written in Java as part of the LabKey Server scientific data web portal.

**By 2024.** Developer turnover had left certain areas of the code untouchable. The article counts 700,000+ lines of C#, 17 years of maintenance by a small team and 200,000+ automated nightly tests.

**Early AI experiments.** Working with Claude.ai in the browser, MacLean kept to contained problems that needed no reference to project code and copied whole C# files back into Skyline. Each session felt like starting from scratch, and he found it "very laborious once changes became more incremental."

**After adopting Claude Code: Files View.** A year-long project to build this panel, which shows all document-related files and offers file system monitoring and drag-and-drop organization, had stalled when its developer left. MacLean finished it in two weeks, and Claude co-authored all the final commits.

**Shortly before the article: the test module again.** A skilled LabKey developer used Claude Code to create setup documentation. MacLean then needed less than a day to add features he had wanted for years and to update the page layout with CSS, which he had previously employed designers to produce.